A Claude API organization is where user profiles get created for traffic that runs on Amazon Bedrock, Vertex AI or Microsoft Foundry. Each user profile stands for one end customer, and its ID is sent with that customer's requests to attribute them. For Bedrock and Vertex AI there is a second option: an organization on Claude Platform on AWS also works as the home for the profiles. That alternative doesn't include Microsoft Foundry.